**Comparison: FactSet, MSCI, S&P Global and LSEG integrations for Claude**

Anthropic's "Cowork and plugins for finance" announcement introduced four partner-led ways to bring institutional data into Claude. Two are MCP connectors, which give Claude direct access to a data platform, and two are plugins built by the partners.

| Provider | Type | What it brings to Claude |
|---|---|---|
| FactSet | MCP connector | Real-time market data, fundamental analysis, earnings estimates and research insights, for financial analysis and investment research workflows |
| MSCI | MCP connector | MSCI's proprietary index data, with insights into index performance, exposures, constituents and methodologies |
| S&P Global | Partner plugin | Capital IQ Pro in Claude's context; skills include company tear sheets, industry transaction summaries and earnings call previews |
| LSEG | Partner plugin | Direct access to LSEG's market data and analytics, for users with active LSEG data entitlements |

Four uses are listed for the LSEG plugin: building DCF (discounted cash flow) models with live yield curves, drafting morning notes with real-time news, rebalancing portfolios with current cross-asset pricing, and analyzing deals with actual financing economics.

The two types are found in different places. FactSet and MSCI are connected from the connector directory in Claude's settings, which also covers other enterprise data sources and is where admins can authorize connections and bundle them into plugins for their teams. The LSEG and S&P Global plugins sit in the public finance plugin repository alongside Anthropic's five finance plugins. A firm can install them directly or customize them for its own workflows, terminology and needs.